A platform engineer at a retailer maintains a nightly job that should always pull the freshest Claude activity numbers. He has written his own date arithmetic to guess which day is ready.

That guesswork can go. On the Get Activity Summaries endpoint (`GET /v1/organizations/analytics/summaries`) of the Claude API's beta organization analytics, `ending_date` is optional. When omitted, it defaults to the most recent available day + 1. Because the end of the range is exclusive, the last entry then covers the most recent available day.

If he does set `ending_date`, for a fixed reporting period, it must be a UTC date in YYYY-MM-DD format and can be at most today, since data typically arrives with a 1-day lag. Recent values may still be revised by a few percent. The endpoint serves Claude Enterprise organizations and requires a `read:analytics` key.